A real estate site's listing assistant, built on Claude Models on Google Cloud (Google managed), uses a homemade keyword filter to guess which questions deserve slow reasoning. It treats "compare these two mortgage offers" the same as "is parking included?"

Adaptive thinking can replace the filter: Claude determines for each request whether to think and for how long. On this platform it is available through the Messages API for:

* Claude Fable 5.2, 5.1, and 5
* Claude Mythos 5.2, 5.1, and 5
* Claude Opus 5.6, 5.5, 5, 4.8, 4.7, and 4.6
* Claude Sonnet 5.6, 5.5, 5, and 4.6
* Claude Haiku 5.5

Where a model leaves it off by default, the request sets:

```json
{"thinking": {"type": "adaptive"}}
```

The assistant's code has to handle responses both with and without thinking blocks.